**Pressing Esc while hooks are checking a prompt**

*Hit Enter, noticed a typo, pressed `Esc` while my prompt hook was still running. Did Claude get the message? Do I lose my text?*

Claude didn't get it. If you press `Esc` or interrupt a Claude Code session while `UserPromptSubmit` hooks are still checking a prompt, the check stops and the prompt never reaches Claude. Text you typed at the terminal comes back to the prompt input, and the hooks check it again when you resend.

There is one exception. A hook can block the prompt at the same moment you interrupt. In that case the prompt stays blocked, you see that hook's block message, and the text doesn't return to the input.